An IT administrator, Samuel, pinned a model in Claude Code's managed settings months ago. Staff who now use Claude Code through an embedding platform report a different model, though the pin is still in place.

This is expected when the host platform sets `CLAUDE_CODE_PROVIDER_MANAGED_BY_HOST`, the variable that marks the host as managing provider routing. Claude Code then ignores model-selection keys such as `model`, `fallbackModel`, and `modelOverrides` in managed settings, whichever managed source delivers them. It likewise ignores variables such as `ANTHROPIC_MODEL` and the `ANTHROPIC_DEFAULT_*_MODEL` family in a managed `env` block. The host's model configuration thereby wins over an out-of-date managed pin.

Samuel keeps one control. An `availableModels` allowlist in managed settings still applies, unless the host supplies its own allowlist.